# Worked example: changing risk posture with /ai-governance-legal:customize

A lawyer using Anthropic's AI Governance plugin (`ai-governance-legal`, in the anthropics/claude-for-legal repository) wants a more cautious practice profile, the stored record of the team's positions. Rerunning the full cold-start interview or hand-editing YAML is unnecessary, because the `customize` skill exists to change one setting. The lawyer types `/ai-governance-legal:customize` and asks to move risk posture from middle to conservative.

The skill prescribes a fixed order for Claude: display the current value (middle), ask for the new one (conservative), explain the downstream effects, get confirmation, and only then write to the config. Its sample explanation for this move, where AIA means AI impact assessment, reads:

> "I'll flag more use cases as conditional rather than approved, surface more AIA follow-ups, and recommend more conservative vendor AI redlines."

Suppose the lawyer also wants to add an escalation contact. The skill says to handle changes sequentially, so the posture change is confirmed before the contact comes up, and the interview is not asked again. For the contact, the sample explanation notes that `/use-case-triage`, `/vendor-ai-review` and `/reg-gap-analysis` will include that person on the relevant risk bands.

Had the lawyer chosen aggressive while the escalation setting read "everything goes to the GC", the skill would have Claude point out the tension and ask which of the two the lawyer wants. Its other example of such a conflict is "EU AI Act in scope" alongside "no systems flagged for the EU".